Shadow mode, rollout percentage and exclusions are the Inference hooks controls that let a Claude Enterprise organization introduce enforcement at its own pace. In shadow mode, the verdicts that the organization's AI security server returns on live traffic are observed but not acted on. The rollout percentage limits inspection to a chosen fraction of requests. Exclusions are narrower than their name may suggest: a member is exempt only when set to **Custom roles** and assigned a role chosen for exclusion.